Cost figures for Anthropic's elapsed-time clock experiments count model tokens only, at Claude Opus 5.5 public list prices; the harness's tools add no charges. Prompt caching is billed as for a Claude API customer who sets a cache breakpoint at the end of each request and uses the 5-minute cache lifetime. A request normally reads the previous request's prompt from the cache and writes the remainder. An attempt's first request writes its whole prompt, as does any request that starts more than 5 minutes after the one before it.